Early in a move to an AI-native software development lifecycle, a Markdown-first system and a legacy tracking system can coexist by pointing at each other. Every Markdown artifact carries the ID of its legacy record, and every legacy record carries the Markdown file's commit SHA, which leaves two sources of truth in place. Claude Academy's AI-native SDLC playbook treats this as a good starting point and the minimum bar, and calls it linkage.